**Notes for a developer moving a job from a homegrown scheduler**

You are replacing your own job runner with a scheduled deployment in Claude Managed Agents, a beta feature (header `managed-agents-2026-04-01`) in which the platform starts an agent session at each cron firing. Four habits from the old system need a second look.

*Waiting for the first firing to see whether the job works.* There is no need to wait until Friday evening. In the Python SDK, where `deployment` is the object returned when you created it:

```python
client.beta.deployments.run(deployment.id)
```

This manual run creates a session immediately. Over raw HTTP the call is `POST /v1/deployments/{deployment_id}/run`. Use it to test before you commit to the schedule.

*Counting on catch-up after downtime.* If your runner replayed whatever it missed, drop that assumption. A deployment that was paused and is then unpaused (`POST /v1/deployments/{deployment_id}/unpause`) continues from the next scheduled occurrence. The occurrences that fell inside the pause are not backfilled.

*Counting on retries.* A rate-limited trigger gets a single attempt. A failed run with `session_rate_limited_error` is written right away, and the schedule tries again only when the next occurrence arrives. Keep this apart from rate limits on API calls inside a session, which the session deals with on its own.

*Polling for job state.* A loop that checks whether a teammate has changed or stopped the job can go. Whenever a deployment is created, updated, paused, unpaused, archived or deleted, the platform delivers a `deployment.*` webhook event that your application can act on.